**Audit, disapprovals and reports: three Markifact skills compared**

Google Merchant Center by Markifact, a plugin listed in the Claude marketplace for fixing, managing and reporting on Merchant Center in Claude, has three skills whose subjects partly overlap. They differ in breadth and in purpose.

| Skill | Purpose | Subjects named in Markifact's listing |
|---|---|---|
| `google-merchant-center-audit` | Review an entire account at once | Disapprovals, product data quality and prices against benchmarks, among other areas |
| `google-merchant-center-disapprovals` | Find and fix disapprovals | Disapproved or limited products, item issues, account-level problems, affected countries |
| `google-merchant-center-reports` | Report on performance | Product clicks and impressions, price benchmarks, price suggestions, best-selling products and brands |

Disapprovals appear under both the audit skill and the disapprovals skill. In the audit they are one topic within a review of the whole Google Merchant Center account. For `google-merchant-center-disapprovals` they are the main subject: that skill is described as fixing them as well as finding them, and it deals with the countries that each issue touches.

Price benchmarks are the other shared subject. The audit skill looks at prices against benchmarks during its account-wide review. The reports skill treats benchmarks as performance information and places them beside price suggestions, click and impression figures, and best-selling products and brands.